**For charts, deck-refresh only retypes the labels, doesn't it?**

It goes further than labels. Anthropic's deck-refresh skill, which sits in the pitch-agent plugin of the financial-services repository, tells Claude to update a chart's underlying series values, the data that drives the chart, so that the bars or lines actually move. Its reasoning is that "Editing just the label without the data leaves a chart that lies." A bar relabeled with a new figure but still drawn from the old value would show the wrong height. In the PowerPoint add-in Claude edits the chart series directly in the live deck, and in chat it regenerates the affected slide, with the same standard in both.